**Code review: summarizing SSO enforcement changes**

The submitted Python function summarizes one activity from the Claude Compliance API feed (`GET /v1/compliance/activities`) of type `org_domain_sso_enforcement_updated`.

```python
def summarize(a):
    state = "on" if a["claudeai_sso_enforced"] else "off"
    return f'{a["domain"]}: SSO {state} via {a["idp_connection_ids"][0]}'
```

**Comment 1: one surface is ignored.** This activity, object `OrgDomainSSOEnforcementUpdated`, reports that a verified domain's single sign-on (SSO) requirement changed per surface. claude.ai and the Console each have their own flag, so `console_sso_enforced` has to be read alongside `claudeai_sso_enforced`.

**Comment 2: the result is shown without the starting point.** Those two booleans describe the state after the change. `previous_claudeai_sso_enforced` and `previous_console_sso_enforced` give the state before it, and a comparison reveals which surface moved.

**Comment 3: indexing the connection list can fail.** `idp_connection_ids` is optional, and it is empty when the domain routes to no identity provider connection. When populated, it lists the connections (IDs like "idpc_01Ab...") in use at the time of the change, in the order they were added to the domain.

**Comment 4: the `domain` lookup is fine here.** On this type, `domain` is a string naming the verified domain and is not marked optional.

Revised version:

```python
def summarize(a):
    lines = []
    for surface in ("claudeai", "console"):
        before = a[f"previous_{surface}_sso_enforced"]
        after = a[f"{surface}_sso_enforced"]
        if before != after:
            lines.append(f'{a["domain"]} {surface}: {before} -> {after}')
    connections = a.get("idp_connection_ids", [])
    lines.append(f"connections: {', '.join(connections) or 'none listed'}")
    return lines
```